Path A of the Common Room plugin's roi-attribution skill is the action-first domain match: it begins with rep actions and looks for accounts that opened opportunities. It handles slices of up to about 150 actions, or 6 pages. Claude fetches the rows from `commonroom_query_analytics` with these settings and follows `cursor` to the end:

```
metrics: ["actions"]
groupBy: ["action"]
limit: 25
```

The `limit` is 25 because larger pages exceed the response size. A bigger slice is narrowed to one rep, one segment, one month or sequence destinations only, and the user is told what was left out.